Niklas Gustavsson, Spotify's Chief Architect and VP of Engineering, told Boris Cherny in an Office Hours conversation that he had been worried AI coding tools would take away the hard mental challenge of solving problems. He enjoys that part of coding enough to do competitive programming in his spare time. Gustavsson said to Cherny, the creator of Claude Code at Anthropic, that "it's turned out that I was wrong." What he likes is solving problems, and the way he solves them proved not to be the most critical piece for him.